**Q: I'm writing one script that lists Claude workspace rate limits on both AWS and Google Cloud. Presumably each cloud wants its own API version string?**

One value serves both. The curl examples for List Workspace Rate Limits (`GET /v1/organizations/workspaces/{workspace_id}/rate_limits`) on Claude Platform on AWS and on Google Cloud (Anthropic managed) send an identical version header:

```bash
-H 'anthropic-version: 2026-10-21'
```

The call to `api.anthropic.com` uses that same value, and the endpoint treats `anthropic-version` as an optional string header. Your script has to branch on other things. AWS uses the host `aws-external-anthropic.$AWS_REGION.api.aws` with SigV4 signing, plus the `x-amz-security-token` and `anthropic-workspace-id` headers. Google Cloud uses `claude.googleapis.com` with a project prefix in the path and a bearer token from `gcloud auth application-default print-access-token`.